# Briefing: Two Frameworks and the Report They Feed

**Subject.** The Problem Inversion Strategies reference, in the scientific-problem-selection skill of Anthropic's Bio-Research plugin, includes numbered frameworks for two of its three strategies for getting around research obstacles. Comparable Goal Substitution (Strategy 2) replaces an unreachable goal, and Answer Seeking Question (Strategy 3) finds a new question for existing data.

**Strategy 2 has six steps.** The researcher names the original goal and the specific reason it failed, then lists what can be done with current data and tools. Three options for comparable goals come next, followed by an analysis of which is most valuable and a communication strategy for framing it.

**Strategy 3 has seven steps.** It opens with the original question, the data obtained and the reason the two do not match. The researcher then states what the data does show clearly, proposes three questions those findings could answer, assesses which is most interesting, and decides how to reframe the paper or project.

**How they differ.** Both frameworks generate three options and finish with framing. Strategy 2 selects the most valuable option, while Strategy 3 selects the most interesting one.

**Where the work goes.** The reference's output is a three-page Problem Inversion Analysis. The first page records the obstacle, root cause, original plan and current capability. The second holds the applications of all three strategies, including Strategy 1 (Unfix Parameters). The third gives the recommended path: selected strategy, new direction, why it is better, communication approach and timeline. Its explanation of why the path is better should claim not just "it works" but "it's more interesting".